Jay Madheswaran, CEO and Co-Founder of Eve Legal, said in Anthropic's case study that Eve was started to take on the heavy manual labor that the legal profession entails. The case study contrasts this with earlier software for the plaintiff-law industry, which typically tracked the labor instead of taking it on. "We went all-in on AI from the start," Madheswaran said. In his account, attorneys using Eve ask, "What work do I need to approve that Eve has already done for me?"